Gareth manages maintenance for a property company. His Teable project has grown to include views for each building, automations, and an app for tenants, and he wants to handle upkeep across all of it from Claude in place of clicking through each screen.

The Teable plugin for Claude includes `teable-assistant-ops`, which operates Teable projects through the `teable` CLI, Teable's command-line tool. Its scope covers tables, fields, views, records, SQL queries, automations, headless routines and apps, so Gareth's building views, his automations and his tenant app all fall within it.

There is one condition: `teable-assistant-ops` requires an environment that can run shell commands, since it works through the CLI. Before relying on it, Gareth needs to confirm that the place where he uses Claude can run shell commands.